**Q: Whenever a new Claude apps gateway instance starts, its attempts to connect to Postgres time out. Is there a way to make it wait longer?**

Yes, raise `connect_timeout_seconds` in the `store` block of `gateway.yaml`. The setting is the number of seconds the gateway waits when it opens a Postgres connection, and timeouts at instance startup are exactly the case it's meant for. The default is `5`, and the value must be a whole number from `1` to `60`. Check your version first: the field requires Claude Code v2.1.274 or later on the gateway server.

```yaml
store:
  postgres_url: ${POSTGRES_URL}
  connect_timeout_seconds: 20
```

The gateway reads `gateway.yaml` once, at startup, so the new value applies to instances started after the change.